An operations engineer is writing an internal guide to the plugins her team uses with Claude. For the one that supplies corporate spending data, she needs to record how many tools it offers and how they are organized.

The Ramp Data MCP, listed in the Claude marketplace as Ramp Data, provides nine tools, and their prefixes sort them into two groups. Six begin with `ramp_rate_` and belong to Ramp Rate, which covers vendor adoption, pricing, and switching trends. Three begin with `ai_index_` and belong to the AI Index, which covers how businesses are spending on AI. Her guide lists them as follows:

```
ramp_rate_list_categories
ramp_rate_get_category_summary
ramp_rate_get_category_vendors
ramp_rate_resolve_vendor
ramp_rate_get_vendor_profile
ramp_rate_compare_vendors
ai_index_get_adoption
ai_index_get_adoption_by_sector
ai_index_get_adoption_by_size
```

Reading the prefix is enough to tell which dataset a tool belongs to.